Pairing one plugin's ID with a version ID copied from a different plugin yields `404` in the Claude Enterprise Plugins API: the value has the `pluginver_` prefix but is not a version of that plugin. Leaving the prefix off yields `400` instead. The exception is the literal `latest`, which escapes the `400` only where an endpoint accepts it, such as the request that gets a single version. These rules govern the `{version}` path value.